**Worked example: a weekly Google Search Console report in Claude Cowork**

Austin Lau manages growth marketing at Anthropic. In "Best practices for getting started with Claude Cowork", dated June 3, 2026, he described how he delegates search reporting to Claude Cowork, the workspace in the Claude desktop app that works on a user's folders and connected apps.

**The data.** Lau has Claude Cowork connected to Google Search Console. It pulls queries, countries and pages and reconciles them into a single sheet.

**The instructions.** He also tells Claude what to focus on:

- Compare the last seven days with the prior seven.
- Filter to specific countries only.
- Flag anything that moved meaningfully.
- Write up the report in the template he wants.

**After the draft.** Once the report exists, Lau can tweak anything in it or ask Claude follow-up questions.

**The schedule.** Scheduling in Claude Cowork runs this job automatically every week. By Lau's account, reporting used to take him about 30 minutes a week and now takes five. Those remaining minutes go to the part that needs his judgement, which is filling in missing context and workshopping the callouts.

**Trying something similar.** Lau's closing advice for beginners points to work of this kind: pick one repetitive task that you do every week, try Claude Cowork on it and see what comes back. He cautions that the first few tasks might feel a little awkward. After a few tries, he says, users quickly go from "how do I use this" to "what do I hand it next."